**I'm new to this plugin. When I run `/pre-meeting`, what will I actually have to say yes to?**

Two things only. In Claude for Financial Advisors, Anthropic's plugin for Claude Cowork, the `/pre-meeting` skill numbers its data sources, and the advisor's agreement is requested for an action at two of them. The first is saving a portfolio to the analytics platform, which the skill calls source 8. The second is running a report on a report-only portfolio system, under source 2. Nothing is saved without the advisor's agreement. Reading data from connected systems is not on that list, so the other questions Claude asks before writing the prep document are requests for facts that only the advisor holds.